**Q: Order of tool calls in TestDino's testdino-runs skill?**

The testdino-runs skill, part of the TestDino plugin in the anthropics/claude-plugins-community repository on GitHub, sets out a five-step preferred flow for inspecting automated test results:

1. Call `health` if the `projectId` is not known.
2. Use `list_testruns` to find the relevant run.
3. Use `get_run_details` for one specific run.
4. Use `list_testcase` or `get_testcase_details` for deeper failure analysis.
5. Use `debug_testcase` when the user wants historical debugging context for a failing test.

The first and last steps are conditional. `health` applies only while the project is unidentified, and `debug_testcase` applies only when the user wants history on a failing test. The middle steps narrow from many runs to one run, then to individual testcases.